**Retrying failed work on a self-hosted Claude Managed Agents environment**

*"Self-hosted worker claimed a work item and died on a memory-store mount error. Session shows `idle`. Is there a way to retry without creating a new session?"*

Yes: send the session a `user.interrupt`. In Claude Managed Agents (beta), a session on a self-hosted environment sits `idle` after its worker fails the claimed work item. The interrupt re-queues that work, and the next worker claim tries it again. In Python:

```python
client.beta.sessions.events.send(
    session.id,
    events=[{"type": "user.interrupt"}],
)
```

This is an exception to the usual behavior, since interrupting a thread idle with `end_turn` or `budget_reached` does nothing. Note also that an interrupt without `session_thread_id`, like this one, applies to every non-archived thread in the session.